# How to tell a bad key from a blocked browser call on the Claude API

Status 401 from the Claude API has two unrelated meanings, and the error message separates them.

1. **Read the start of the message.** If it begins `CORS requests are not allowed for this Organization`, the credential is not at fault, so go to step 3. Otherwise continue with step 2.

2. **Check the credential.** An ordinary 401 `authentication_error` reports an issue with what you sent to authenticate, for example an API key that is malformed, revoked or expired. The platform adds possibilities. With Claude Platform on AWS, your AWS credentials or the SigV4 request signature may be the problem. With Claude Models on Google Cloud (Anthropic managed), it may be your Google Cloud credentials.

3. **Understand the block.** Browsers add an `Origin` header to the request, and a setting on your organization or workspace refuses requests that come directly from a browser.

4. **Read the end of the message to learn what kind of setting applies.**

   | Ending | When it appears |
   | --- | --- |
   | `because of custom retention settings` | Only for data retention arrangements, such as zero data retention (ZDR) |
   | `because of its settings` | For every other setting that blocks browser requests |

5. **Move the call to a server.** With either ending, nothing that you alter in the browser request will fix the error. Have the page talk to your own back end, and let the back end send the request to the Claude API.